The Gmail connector for Claude includes tools for filters, spam and trash, as shown in its Claude marketplace listing. The filter tools are `create_filter` and `list_filters`. For spam, the listing names `mark_message_spam`, `mark_thread_spam` and `unmark_message_spam`. Trash has two tools, `trash_message` and `trash_thread`, one named for messages and the other for threads.